**Which Plugin changes move the timestamp**

Editing a Plugin's installation settings or shares does not change its modification timestamp in the Claude Enterprise Plugins API. A change of served version does move it, even when an unpinned Plugin is merely pinned to the version claude.ai was already serving. Adding a new version normally moves it too. Code that watches for installation or share changes therefore cannot rely on this value, which is the RFC 3339 `updated_at` field of the `BetaPlugin` object.